On a new laptop, Amara, who runs a language-tutoring startup, clones a repository and asks for a status review of her agent. She has not brought over her project folder or her API key.

The `wrap-up` skill in anthropics/launch-your-agent, which reviews a Claude Managed Agent build, treats those two gaps differently. It depends on a `./my-agent/` folder made by the `/launch-your-agent` skill. When that folder is missing, the skill tells Claude to say so, stop, and point her at `/launch-your-agent`.

The key is optional. With the folder in place but no `ANTHROPIC_API_KEY` in `my-agent/.env`, the wrap-up continues in describe-only form, and Claude says in one sentence that live status needs the key in `.env`. For a full review, Amara needs both the `my-agent/` folder and her key in that file.